`credential_limit_exceeded` means that a Claude Tag Bundle already holds as many credentials as it can. A credential is a secret kept by the Bundle for an outside service. The code comes back with HTTP status 400, in `error.details.error_code`, from the beta Create Bundle Credential endpoint at `POST /v1/organizations/claude_tag/bundles/{bundle_id}/credentials`. Only a create request returns this error.